Picture a dashboard that follows a long agent turn on self-hosted Claude Managed Agents and authenticates through single sign-on. On a release after 0.17.0, its updates can stop with no error while the agent keeps working. The dashboard needs to get a fresh token, connect again, and fill the gap by listing past events. The cause is a rule that closes the event stream 1 minute after the single sign-on token expires.